# Exercises: The Anthropic Terraform Provider and the Two AWS Platforms

The beta `anthropics/anthropic` provider has two AWS-related values for its `platform` argument. Try each exercise before reading the answer.

**1. Which product does each value select, and what else is set?**
`"aws"` selects Claude Platform on AWS and goes with `aws_region`, `aws_account_id` and `workspace_id`. `"bedrock"` selects Claude Managed Agents on Amazon Bedrock and goes with `aws_region` and `aws_account_id`.

**2. A block has `platform = "aws"` and a `profile`. What happens?**
The provider refuses `profile` on Claude Platform on AWS, as it refuses `organization_id`. It uses AWS credentials instead of Claude API credentials there, and fewer resources are available.

**3. A Bedrock run starts as an IAM user, in a shell that exports `AWS_BEARER_TOKEN_BEDROCK`. Name both problems.**
The provider stops while that variable is set, so unset it. Terraform also has to run as an IAM role and not as an IAM user. On Bedrock, leave out `organization_id` as well, and use only the provider's Amazon Bedrock types.

**4. What form does a Bedrock agent's model take?**
It is an inference profile ID, for example `us.anthropic.claude-sonnet-5-5`.

**5. A Bedrock agent should use a memory store. What goes in its `tools`?**

```hcl
{ memory_toolset_20261030 = {} }
```

**6. Why not copy a tool definition from a Claude API request body?**
Shapes can differ. Terraform `tools` entries are keyed by type, as `{ agent_toolset_20260401 = {} }` also shows. Take arguments from the resource's Terraform Registry page or `docs/resources/` in `anthropics/terraform-provider-anthropic`, whose `examples/` directory has working configurations.